# Decision guide: which Canopy scenario covers a given fault?

Canopy, a JIRA-like project management app, is specified in `prompts/canopy/BUILD_PLAN.md` in the archived repository anthropics/riv2025-long-horizon-coding-agent-demo. When a build misbehaves, the plan's numbered integration scenarios show what was expected.

Scenarios 3 to 12 divide by topic: Kanban drag and drop (3), epic and child issue management (4), search and filtering (5), sub-task workflow (6), board column customization (7), comments and activity log (8), reports and dashboard (9), keyboard navigation (10), data export and import (11), and theme and preference persistence (12).

**If an overfull column shows no warning**, consult scenario 3. A third issue added to In Progress under a WIP (work in progress) limit of 2 must trigger a warning.

**If a drag between swimlanes leaves the assignee unchanged**, scenario 3 applies again. With swimlanes by Assignee on, moving an issue to another swimlane assigns it to that user.

**If an epic shows no progress or no timeline bar**, read scenario 4. Issues link through the Epic field, the epic's detail panel lists children with progress (33% if 1 of 3 is Done), and the Roadmap view's bar reflects the epic's dates.

**If columns cannot be changed**, use scenario 7. Project Settings > Workflow adds a column with a WIP limit, a click on the header renames it inline, and deletion follows moving its issues to Done.

**If a backup fails**, turn to scenario 11. "Export Project Data" in Project Settings yields a JSON file, "Export All Data" under Settings > Data Management yields a complete backup, Import restores exported data, and Clear All Data resets the app to a fresh state after confirmation.